Luis, a consultant, is trying out Claude Gateway in a brand-new Google Cloud project. He has applied the Terraform module for Cloud Run from the anthropics/claude-code repository and now needs to finish the first sign-in setup in a browser. His project has no link to a corporate network, and the service has no public URL.

For a greenfield trial like this, where the private-access networking (a Private Service Connect endpoint, a Cloud DNS private zone for `run.app`, and on-prem routing) is absent, the OAuth bootstrap is completed from inside the VPC. The module's README gives one example: proxy the browser through a VM that sits in the VPC, using an SSH SOCKS tunnel over IAP. Luis's browser traffic then passes through that in-VPC machine, which the default internal-only ingress allows to reach the service.